Text typed as an answer while attesting to a control on the claude.ai Security posture page is saved as the attestation's comment, and Anthropic keeps it together with the control's latest attestation. An organization on a HIPAA-ready Enterprise plan should not assume that its attestations go unstored. The same holds with customer-managed encryption keys or with zero data retention for Claude Code, since Anthropic stores Security posture attestations in all three cases.